**Q: Quick pre-build sanity check. We plan to rely on structured outputs so our Claude offering stays non-promptable, and our organization has a customer-managed key. Anything to verify first?**

Yes. A customer-managed key turns off or changes certain features, and with some models structured outputs are among them. Your guardrail has Claude return values, such as product IDs, that your code looks up so that end customers see your data instead of free text. Before building on that, check the list of what the key turns off or changes against the Claude model you intend to use. Look again if you later move to another model, since the effect depends on the model and a model change calls for retesting the limit anyway.